The reminder texts that a veterinary clinic sends to pet owners are drafted by an Azure Functions app. Its developer has been pasting a Claude API key into the app settings and would rather let the function prove who it is with the managed identity that Azure already gives it.

Workload Identity Federation on Claude Platform does this: the app trades a Microsoft Entra ID token for a short-lived Anthropic access token. To set up the Anthropic side, open the Workload identity page in the Claude Console at `platform.claude.com/keys/workload-identity`, click **Connect workload**, and pick the **Microsoft Entra** tile. The wizard creates three resources: a federation issuer for the Entra tenant, a service account, and a federation rule that matches the token's claims. A developer who prefers scripts can send the same values to the Admin API instead.